Claude Cowork's built-in browser, which Claude opens in the Cowork side panel for web tasks, offers two ways to handle logins. A user can sign in once for every session, or import cookies in order to stay signed in. Support for importing cookies depends on the operating system: on macOS it covers Chrome, Edge and Firefox, while on Windows and Linux it covers Firefox.